**`ANTHROPIC_API_KEY` first: the five-step search in PHP and Ruby**

`ANTHROPIC_API_KEY` heads the list that the Anthropic PHP and Ruby clients search when given no credential argument, in the releases for Claude API version `2026-10-21`:

1. `ANTHROPIC_API_KEY`
2. `ANTHROPIC_AUTH_TOKEN`
3. `ANTHROPIC_PROFILE`
4. The workload identity federation variables
5. The active profile on disk

The first match wins. Ruby already used this order, while PHP formerly tried step 5 before step 4. Ruby now skips an empty key or token variable, whereas an empty `ANTHROPIC_API_KEY` used to hide the token and every later option.